**Terminal resume and the stored permission mode in Claude Code**

A terminal resume in Claude Code means one of these commands, run without `-p`:

```
claude --continue
claude --resume <session-id>
claude --resume <name>
```

The third form counts only when the name matches a single session. On this path, Claude Code loads the transcript and restores the permission mode the session was in. Exceptions exist for sessions that ended in `bypassPermissions`, `plan`, `auto` or Manual mode; `bypassPermissions`, for example, isn't restored. To override the restored mode, pass `--permission-mode` or `--dangerously-skip-permissions`.